Having a weekly report draft already waiting on Friday is the aim of a tip in Anthropic's product guide for Claude Cowork. The feature involved is scheduled tasks, which can have Claude Cowork begin the draft on its own every Friday morning, for example. That tip is paired with another for recurring reports: create the template a single time, then use the same one each week.